Luis is meeting a retiree tomorrow and wants to see her upcoming transfers and any unanswered notices on her accounts, without firm-wide clutter. When the custodian (for example Schwab) is connected, the `/pre-meeting` skill in Anthropic's Claude for Financial Advisors plugin always reads three kinds of custodian-only data. The first is the household's accounts: masked account number, registration type, account title and date opened. The second is scheduled money movement, meaning recurring and upcoming transfers with direction, amount, frequency, next date and status. The third is open account alerts that need a reply or are marked urgent. Only alerts tied to one of the household's accounts are read. Firm-level and master-account items are left out even when urgent, and an alert that needs no reply and isn't urgent stays out of the doc entirely.